`login_scopes` is a field of an issuer entry, the block under `auth.issuers` that describes an identity provider to a self-hosted Claude Managed Agents server. It holds the scopes that the provider needs before it issues a token whose `aud` claim appears in the same entry's `audiences` list. The field is part of the setup for developer login from a terminal, for example:

```yaml
login_scopes: [openid, cma-server.access]
```